**What grounds for processing personal data under GDPR does Anthropic's legal plugin list, and what has to be written down?**

The `compliance-check` skill in Anthropic's Legal Productivity Plugin says that the GDPR (General Data Protection Regulation) requires a lawful basis to be identified and documented for each processing activity. It names six bases: consent, contract, legitimate interest, legal obligation, vital interest and public task. Consent is thus one option among six in the skill's list. As a separate obligation for in-house legal teams, the skill says to maintain Article 30 records of processing activities. These summaries are not legal advice, and the skill advises verifying current requirements with authoritative sources.